**I'm about to upload a new version of our organization's Plugin with the Claude API. My understanding is that members always get whatever I uploaded last. Is that right?**

That holds only when the Plugin's served version has not been pinned. The served version is the one the organization's members receive. When you call Create Plugin Version, the version you upload normally takes that role:

```
POST /v1/organizations/plugins/{plugin_id}/versions
```

The exception is pinning. If the served version of the Plugin has been pinned, your upload is still added as a new version, but it does not become the version served to members. So check whether the Plugin is pinned before assuming that an upload has reached members.